**Ever since I disabled thinking on Claude Opus 5, my users sometimes see weird `<thinking>` tags in replies, and once something that looked like a tool call printed as plain text. What's going on?**

You are seeing a known effect of running Claude Opus 5 with thinking off. In that mode the model can put a tool call into its text, or let `<thinking>` and other internal XML tags appear in the output.

The recommended fix on the Claude API is to stop sending `{"type": "disabled"}` and use adaptive thinking at a lower effort level. You get adaptive thinking by omitting the `thinking` parameter or by sending the type explicitly, and you set effort with `output_config.effort`. For example, with effort at `low`:

```json
"thinking": {"type": "adaptive"},
"output_config": {"effort": "low"}
```